**Controlling PIN generation and format in a Zoom cobrowse integration**

A developer who wants their own application flow to decide how a PIN gets created, and what that PIN looks like, has a named mode for this purpose. The `cobrowse-sdk` skill calls it Bring Your Own PIN, abbreviated BYOP, and covers it in an example page titled "BYOP Custom PIN". That skill ships with the Zoom plugin, a partner-built Claude plugin for planning, building and debugging Zoom integrations, kept in the `anthropics/knowledge-work-plugins` repository on GitHub.